To describe how to reach the Snowflake SQL API v2, Anthropic's claude-tag-plugins repository on GitHub carries an endpoint reference that builds every URL on `https://${SNOWFLAKE_ACCOUNT}.snowflakecomputing.com`. The repository holds plugins for @claude, each linking the agent to a single SaaS service so that a workspace can connect exactly the services it uses. The Snowflake reference is found at `snowflake/skills/snowflake-api/references/api.md`, inside the snowflake-api skill of the Snowflake plugin.